**I found two Claude API routes that both seem to put a service account in a workspace. One starts from the service account and one starts from the workspace. Do they do different things, and do I have to call both?**

One call is enough, because the two routes create the same membership. `POST /v1/organizations/service_accounts/{service_account_id}/workspaces` (Add Workspace To Service Account) is a mirror of `POST /workspaces/{workspace_id}/service_accounts`. What differs is the side you address it from. With the first route the service account's ID goes in the path and `workspace_id` goes in the body, while the second route has the workspace's ID in the path. The service-account route requires an OAuth access token with the `org:admin` scope and does not take Admin API keys.